`http_client` is the Anthropic Python SDK setting that replaces the HTTP client, the component that sends requests and receives responses. You set it when you create the SDK client. Other Anthropic SDKs have their own equivalents, also set at client creation:

| SDK | Setting |
| --- | --- |
| Python | `http_client` |
| TypeScript | `fetch` |
| C# | `HttpClient` |
| Go | `option.WithHTTPClient()` |
| Java | `ClientOptions.builder().httpClient()` |
| PHP | `requestOptions: ['transporter' => $httpClient]` |

The Ruby SDK is an exception to this mechanism.